Two pipelines run at a birdwatching app. One handles plain species write-ups cheaply overnight. The other makes live calls for any write-up where Claude must look something up online, crunch sighting counts or reach the team's own data connector. The developer assumed that tool-using work could only happen live.

The split is unnecessary. The Message Batches API, which processes many Messages requests asynchronously at 50 percent lower cost, accepts requests that use server tools, meaning tools that run in Claude Platform's server-side loop. Every server tool works there: web search, web fetch, code execution, MCP connectors, advisor, and tool search. The species lookups can use web search and web fetch, the counts can go through code execution, and the data connection can use an MCP connector. All of those requests can be submitted in the same overnight batch as the plain write-ups.